By default, URLs that appear in the results of both the `web_search` tool and the `web_fetch` tool may be fetched by a Claude Managed Agents agent. That default, called `all`, can be replaced with `none`, or with an `only` or `except` list whose names are limited to "web_search" and "web_fetch". In the Anthropic Terraform provider, which is in public beta, this choice is made in the `anthropic_beta_agent` resource through `tools.agent_toolset_20260401.configs.web_fetch.url_sources.server_tool_results`.

```terraform
# inside tools.agent_toolset_20260401.configs.web_fetch.url_sources
server_tool_results = { none = {} }
```